**Q: After moving to the new Claude computer use toolset, I'm getting `zoom` calls that I never turned on and never built. How do I stop them?**

The default flipped. On the earlier tool, `enable_zoom` defaults to `false`; on `computer_toolset_20260801`, the `zoom` member tool is on unless you disable it. If your environment has no zoom implementation, switch it off through the entry's `configs` object to keep the old behavior:

```json
{
  "type": "computer_toolset_20260801",
  "configs": {
    "zoom": { "enabled": false }
  }
}
```

Don't try `enable_zoom` here, since the toolset rejects that field. The alternative is to implement zoom and leave `configs` out altogether. Claude can then inspect a region at full resolution, which helps when clicks narrowly miss small targets.